Fatima opens the saved summary from her recipe-planning chatbot and finds a long passage wrapped in `<think>` tags above the useful notes. That passage would be carried into the conversation once the summary replaces the old messages.

The Claude Cookbook recipe "Session memory compaction" (Anthropic Python SDK, `claude-sonnet-4-6`) strips such blocks, since they are not needed in session memory, its term for the stored summary. Its instant compaction class cleans both the first summary and every updated one with this helper:

```python
def remove_thinking_blocks(text: str) -> tuple[str, str]:
    import re
    matches = re.findall(r"<think>.*?</think>", text, flags=re.DOTALL)
    cleaned = re.sub(r"<think>.*?</think>\s*", "", text, flags=re.DOTALL).strip()
    return cleaned, "".join(matches)

summary, _ = remove_thinking_blocks(response.content[0].text)
```

The helper returns the cleaned text and the removed blocks. `_create_session_memory` and `_update_session_memory` each keep the first value and discard the second, so Fatima should apply it in both places.